**Two Claude Code sessions, one fix: a comparison**

Coding tools used to be free or sold for a flat fee. An editor cost the same whether a developer fixed one test or fifty in an afternoon, so a single task had no price of its own. Lydia Hallie's article "Maximizing the value of your Claude Code sessions" (Anthropic, August 14, 2026) observes that agentic tools such as Claude Code change this: a task now has a price, and that price depends on how the session runs. Hallie contrasts two routes to the same fix.

| | Direct session | Wandering session |
|---|---|---|
| First move | Reads the test and the file it covers | Greps around the repo |
| Files read | Two | A dozen, on the way to the same two |
| Length | A handful of turns | Each turn also carries everything read since the morning |
| Result | The fix | The same fix, for more tokens |

The second session has a further drawback, because the model spends it thinking about ten files it did not need.

Two of the article's habits push a session towards the left column. When a user @-mentions a file and does not merely name it, Claude Code attaches the file to the message, which removes a Read call or a search. Noisy commands should get quiet flags or run in a subagent, since their output is added to the conversation like a file and stays until the session ends.

In Hallie's definition, being efficient is about where tokens go, which should be towards the request itself. It does not mean lowering the overall count.